"When does this thing actually stop?" asks the reviewer of a pull request for a meal-kit recipe assistant. The Python code is a plain `for` loop over Claude's messages, with no visible exit condition, and a Cancel button is planned for next sprint.

The loop iterates over the SDK tool runner, a beta feature of Claude Platform that executes tools for Claude and yields each message. It has three exits. First, Claude returns a message that contains no tool use, which is the ordinary finish. Second, the runner reaches `max_iterations`, a limit that applies only if the developer set it. Third, the application's own code runs a `break` statement, which is permitted at any iteration.

For the recipe assistant, the Cancel button maps to the third exit: the loop body checks whether the user cancelled and calls `break`.